A volunteer who maintains an open-source scheduling library wants automated security feedback on contributions, but her code is hosted where anyone can read it. She wonders whether that openness changes anything. It does. Anthropic warns that in a public repository, the results of pull request review by the Claude Security plugin for Claude Code can disclose a live vulnerability. The feature, announced in beta on Nov 24, 2026, runs through the plugin's GitHub Action in GitHub Actions. Anthropic pairs this warning with another that she also has to weigh: review belongs only in a repository where she trusts everyone who can push. She considers both points before deciding whether to add the workflow file to the public project.